Command defaults for certificate authority (CA) replacement on a Claude Enterprise MCP tunnel hold unless a step says otherwise. Helm commands use `values.yaml` and the name `mcp-tunnel`. Docker Compose commands run in the install's deployment directory. An install with another name uses that name in place of `mcp-tunnel` in each step and command, including on linked pages. Argo CD and `kubectl apply`, Kustomize included, follow the Helm instructions wherever they have none of their own.